**Two budgets compared: Managed Agents session budgets and Messages API `task_budget`**

Claude Platform uses the word "budget" for two separate features, and only one of them limits spending.

| | Session budget | `task_budget` |
|---|---|---|
| Product | Claude Managed Agents | Messages API |
| Unit | Dollars, written in cents (`"500"` is $5) | Tokens |
| Force | Hard cap, enforced by the platform | Advisory |
| Scope | One session | One agentic loop |
| Purpose | Stop new model requests at the cap | Help the model pace itself |

Suppose a developer wants a long code-migration run to stop taking on new work at about $25. `task_budget` cannot deliver that: the model reads it as guidance for pacing, and the platform does not treat it as a spending ceiling. A Managed Agents session budget can, with `max_list_cost` set to `{"amount": "2500", "currency": "USD"}`. Consumption is priced at public list rates. On reaching the cap, the session goes `idle` with `stop_reason: budget_reached`. The request that crosses the cap still completes, so the final cost can land somewhat above it.

Choosing the session budget brings a prerequisite. The budget is set when a session is created, and a session cannot be created until an agent exists for it to reference by ID. The agent, which defines the model, system prompt and tools, is a persistent and versioned resource rather than a parameter passed with each run. The developer creates it once, updates it in place when the configuration changes, and sets `budget` on each session that needs a cap.